**Human genetics, Cancer genomics and Gene regulation plugins**

Human genetics is the Claude Science plugin for BioBank Japan, ClinGen, FinnGen, gnomAD, and GWAS Catalog. Cancer genomics covers cBioPortal, CIViC, ClinicalTrials.gov, and PubMed. Gene regulation covers JASPAR, Rfam, UCSC Genome Browser, and UniBind. Claude Science is a set of plugins that you turn on in Claude, and these three belong to the **Claude Science: Life sciences** set.